**Fix one rejection, meet another**

A game studio's playtesting agent has collected many request options over time. To cut time to first token in long loops, the developer switches to sending only new messages. The first call returns a 400; after one option is removed, a different 400 appears.

The switch was to message threads, a Claude API beta for the Messages API (header `message-threads-2026-08-12`). `error_code` `thread_unsupported_request` means that the request relies on a feature or an organization setting that threads don't support. Most unsupported thread requests are rejected with this code, though not all. A request with several such problems gets an error naming only one, which explains the sequence.

Either remove each named feature (`error.details.unsupported` identifies it when present) until the request passes, or keep the features and send the full conversation without the `thread` parameter.